The Go compiler is rejecting Ravi's line that fetches the output of a bulk translation job. He wrote `results, err :=` out of habit, as he does for the calls that create and fetch the job.

In Anthropic's Go SDK, the results of a beta message batch are read with `client.Beta.Messages.Batches.ResultsStreaming`, and this method has a single return value: `*jsonl.Stream[anthropic.BetaMessageBatchIndividualResponse]`. The other beta batch methods (`New`, `Get`, `List`, `Delete` and `Cancel`) return a `(value, error)` pair, which explains Ravi's mistake.

```go
// query is an anthropic.BetaMessageBatchResultsParams
stream := client.Beta.Messages.Batches.ResultsStreaming(ctx, messageBatchID, query)
```

The arguments are a context, the batch ID string, and an `anthropic.BetaMessageBatchResultsParams` query. The call goes to GET /v1/messages/batches/{message_batch_id}/results. Assigning the result to one variable fixes the build.